`registerAppTool` is the function that registers the server-side tool in the display-only chart template of the `build-mcp-app` skill (mcp-server-dev plugin, anthropics/claude-plugins-official). It takes the server, a tool name, a config object and a handler. The config holds a `description`, an `inputSchema` and a `_meta.ui.resourceUri` value that points to the widget's HTML.

```typescript
registerAppTool(server, "show_chart", {
  description: "Render a revenue chart",
  inputSchema: { range: z.enum(["week", "month", "year"]) },
  _meta: { ui: { resourceUri: "ui://widgets/chart.html" } },
}, async ({ range }) => {
  const data = await fetchRevenue(range);
  return {
    content: [{
      type: "text",
      text: `Revenue is up ${data.change}% over the ${range}. Chart rendered.\n\n` +
            JSON.stringify(data.points),
    }],
  };
});
```